**Since the Messages request gets rebuilt every turn, swapping the tools array between tool runner iterations should be harmless, right?**

It can fail, so avoid editing anything that the beta tool runner in Anthropic's SDKs has already sent. There are two separate causes.

The first is message threads, which the runner uses by default wherever they're available. On a thread, the system prompt, the tools, and the fixed parameters can't be edited. Creating the runner without a thread removes that restriction.

The second is preserved thinking. On models that have it, changing the system prompt, the tools, or an earlier message invalidates the thinking blocks that come after the edit, and the next request can get a 400 error even if you never requested thinking.